Component names, props and design values can be guessed from training data, or they can be looked up in information that belongs to the organization itself. One Claude marketplace listing describes the second approach: before any code is written, Claude sends a query for live information specific to the organization. The claim comes from the listing for Tseha (Tseha.io), and it applies when Tseha is connected to Claude.